# Claude-Specific Technique and General Craft in Prompt Engineering

A prompting technique is a repeatable way of writing or arranging a prompt to improve a model's output. Anthropic documents a set of such techniques for Claude. Six named examples show the range: clarity, examples, XML structuring, role prompting, thinking, and prompt chaining. The list is illustrative of a larger set, and the whole set is gathered in one place, the "Prompting best practices" page on Claude Platform. A developer who wonders how to apply XML structuring and a developer who is considering prompt chaining both consult the same page.

Technique for Claude is one layer of the subject. A second layer is general prompt engineering craft, which extends beyond anything specific to Claude. For this broader layer Anthropic recommends its blog post "best practices for prompt engineering", published at claude.com/blog/best-practices-for-prompt-engineering. The division gives a simple rule for choosing what to read: questions about techniques for Claude go to "Prompting best practices", and questions about the wider craft go to the blog post.

The age of a resource also affects how much weight it carries. Anthropic's GitHub prompting tutorial (`anthropics/prompt-eng-interactive-tutorial`) teaches fundamentals with plenty of examples, but its authors wrote it for Claude 3 models. "Prompting best practices" is a living reference. When the tutorial recommends one approach and the best practices page recommends another, the best practices page takes precedence.

Consider a student who finishes the tutorial and then begins role prompting on one of Claude's latest models. The student keeps the fundamentals, looks up role prompting in "Prompting best practices", and adopts that page's advice on any point where it departs from the tutorial.